Three files sit in a Claude Enterprise project belonging to a team that writes tax-free shopping kiosk software: a spec nobody has touched in a year, an old test plan edited this morning, and a brand-new design note. A developer wants to know whose encryption key protects each file's search entry. The company's own key, a customer-managed encryption key (CMEK), has been in effect for a week.

Timing decides it. The key takes effect up to a day after it's added, and chats and project files added or updated after that are indexed under it. Content indexed earlier stays under Anthropic's key until it's updated or deleted.

The edited test plan and the new design note fall on the company's side of that line. The untouched spec's indexed content remains under Anthropic's key, and it stays there until someone updates or deletes the file.